**Our files sit in a bucket on our storage provider's domain, not ours. Can that be an approved file host for a Claude connector?**

It can be. For a bucket host or account host on a storage provider's domain, enter the exact host name under **File hosts** in the developer portal at claude.ai/directory/manage. A reviewer can ask you to confirm that the host is yours.

If the portal refuses the host, serve the files from a host on your own domain instead. Keep in mind the difference between a host specific to your bucket or account and a shared one: Claude refuses URLs on another company's storage or CDN host that all of that company's customers share.